A weather-station network has a Rust gateway that talks to Claude with tools. Its developer saw a colleague's Python agent catch tool errors and rewrite results before Claude received them, and he is now searching the Messages API request fields for the switch that enables this.

No such field exists. The colleague was using the Claude SDK tool runner (beta), and its intervention hooks are SDK helper features, not separate API parameters. That covers error interception (`generate_tool_call_response()` / `generateToolResponse()`), result modification, per-turn retries and the take-over, where code denies a tool call from the loop. Helper names and behavior vary by SDK: Go, for instance, has no take-over.

The runner is available in Python, TypeScript, Java, Go, Ruby, PHP and C#. Rust uses the manual agentic loop, so the gateway's own code inspects and edits each tool result before sending it to Claude.